**Q: Is the fallback credit token purely a billing thing? A colleague claims it does more than save money.**

Your colleague is right. On the Claude Messages API, a fallback credit token (beta `fallback-credit-2026-07-01`) does two jobs. The first is cost: retrying a refused request on a different model becomes cheaper, because the part the refusing model read from its prompt cache is billed at the cache read price. The second is continuation: the token can let the fallback model pick up the partial answer where the first model stopped. Continuation isn't always offered. Check `fallback_has_prefill_claim` in the refusal's `stop_details`, and when it is `true`, append the refused content as a final assistant message on the retry.